A finance operations analyst named Tomás reconciles vendor invoices every month and wants an AI agent to do it the way his department does. He knows the process well but isn't sure how to turn that knowledge into instructions the agent can reuse.

An Agent Skill fits this need: it packages instructions in a `SKILL.md` file that the agent reads when the skill activates. Effective skills rest on real expertise, so the key is getting Tomás's domain-specific context into the creation process. He has two routes. He can work through an actual reconciliation in conversation with an agent, giving context, corrections and preferences as he goes, and then extract the reusable pattern. Or he can gather existing project artifacts, such as the department's internal documentation and past failure cases with their resolutions, and ask an LLM to synthesize a skill from them.